A call sent to the workspace URL is why creating, retrieving, listing or updating a user profile fails in five older SDK clients for Claude Models on Google Cloud (Anthropic managed). The releases that end the problem are 1.0.1 for C# `Anthropic.GoogleCloud`, 1.1.1 for TypeScript `@anthropic-ai/google-cloud-sdk`, 1.3.0 for PHP, 2.3.0 for Python and 3.3.0 for Java. Use the latest client or call the organization-level base URL. Delete isn't listed in the docs among the platform's user profile operations.